A CI-style run in the TypeScript Agent SDK may need the shared `.claude/settings.json` file while skipping user and local settings. Listing just `"project"` achieves that, because `query()` loads whichever settings files are named in its `settingSources` option. If you write your own list and expect CLAUDE.md project instructions to load, `"project"` must be among the entries.

```typescript
import { query } from "@anthropic-ai/claude-agent-sdk";

// Project settings load; user and local settings are ignored
const result = query({ prompt: "Run CI checks", options: { settingSources: ["project"] } });
```